**Q: In Claude Managed Agents, subagents can each run a different model and toolset while working on the same files, correct?**

Correct. The feature is multiagent orchestration, which Anthropic introduced for Claude Managed Agents at Code w/ Claude SF 2026. A lead agent can delegate work to specialist subagents, and those subagents work in parallel on a shared filesystem. Each one has its own model, its own prompt, and its own tools. For anyone who needs to inspect what happened across the lead agent and its subagents, the whole flow is traceable in the Claude Console.